**I've used Claude for a while and want it to check things more before answering. Is there a setting that affects that?**

Look at the effort setting, which you can choose in Cowork, Chat and Claude Code. On every turn Claude decides whether to gather more context before replying, and how readily it does so depends partly on effort.

At higher effort, Claude is more likely to search, read and check before answering. That usually means a better answer, and it also means a bigger context window, since more material gets pulled in. At lower effort, Claude is more likely to answer directly. These are tendencies, and effort is only part of what drives the decision, so a higher level makes checking more likely without guaranteeing it.